A person who writes from an official e-mail address, posts through an official social media account, or serves as an appointed representative at an event, online or offline, is officially representing the community in public. Conduct rules cover that person in those public spaces just as they cover activity inside all community spaces. That reach is defined under the heading "Scope" in the Code of Conduct of anthropics/claude-code-playground, a GitHub repository maintained by the Anthropic DevRel team.